**What "uses async tools" means in the Claude Messages API**

"Uses async tools" describes a Messages API request that has at least one of three things: the wait tool, a running result, or a late result. The wait tool is the tool whose name is always `wait`. A running result is a `tool_result` block with `status: "running"`, and a late result is one that follows an earlier result of the same call. Any one of the three is enough for the label to apply.